A grant writer at a small nonprofit keeps every proposal in Google's online word processor. She is tired of copying paragraphs into a chat with Claude and then pasting the revised text back into the file by hand. She wants Claude to open the proposal itself and make changes there.

The Claude marketplace has a listing for this among its plugins, called Google Docs, with the tagline "Edit, comment on, and summarize your documents." It connects Google Docs to Claude, which lets Claude both read a user's documents and edit them. Reading and editing are the two things she has been doing through copy and paste. She opens the listing at claude.com/marketplace/plugins/google-docs and selects "Add to Claude." Once the connection is in place, Claude works on the documents that she links to, so she gives it the link to the proposal she wants changed.